**Onboarding conversation: Mythos models, Managed Agents and the three AWS routes**

*New engineer:* We reach Claude through AWS. Where do classifier refusals show up for us?

*Lead:* A classifier refusal is a successful response with `stop_reason` set to `refusal`, returned after a safety check declines the request. AWS has three routes: Amazon Bedrock, Amazon Bedrock (bedrock-runtime) and Claude Platform on AWS. Tell me the API first.

*New engineer:* One service is built on Managed Agents.

*Lead:* Only Claude Platform on AWS lists refusals for Managed Agents among those three, and the status is Beta. Both Bedrock routes name just the Messages API, and so do Claude Models on Google Cloud and Microsoft Foundry.

*New engineer:* Which models does Claude Platform on AWS cover?

*Lead:* The same nine for Managed Agents and for the Messages API, where the status is Available: Claude Fable 5.2, 5.1 and 5, Claude Opus 5.6, 5.5 and 5, Claude Sonnet 5.6 and 5.5, and Claude Haiku 5.5. No Claude Mythos model is on either list.

*New engineer:* Our other service calls the Messages API with Mythos, on both Bedrock routes.

*Lead:* Claude Mythos 5.1 is the one Mythos version that both of them list. You'll also find it under Claude Models on Google Cloud and Microsoft Foundry (hosted on Anthropic), though not under Microsoft Foundry (hosted on Azure).

*New engineer:* And Claude Mythos 5.2?

*Lead:* Within AWS, bedrock-runtime alone lists it, so Amazon Bedrock and Claude Platform on AWS are out. Beyond AWS it appears on Claude Models on Google Cloud and Anthropic-hosted Foundry, and not on Azure-hosted Foundry.